**Adjusting a corporate practice profile with `/corporate-legal:customize`**

The corporate-legal plugin in Anthropic's GitHub repository anthropics/claude-for-legal keeps a practice profile, a configuration first written by a setup conversation called the cold-start interview. The `/corporate-legal:customize` skill exists so that a user can alter a single item in that profile without repeating the whole interview and without editing YAML by hand. It is intended for requests such as "change my [thing]", "update my profile", "edit my config" or "customize", and it accepts as its argument either a section name or a description of the change wanted.

Before asking what to adjust, the skill has Claude lay out the profile as a grouped map, with one line summarizing each current value. The ten groups are Company / who you are, Active modules, Risk posture, People, one group each for the M&A, Board & Secretary, Public Company and Entity Management module settings, Workflow, and Integrations.

Two of these groups shape the plugin broadly. Active modules records which of the four modules (M&A, Board & Secretary, Public Company, Entity Management) are on, and switching one on or off changes which skills prompt for setup. Risk posture takes one of three values, conservative, middle or aggressive, and bears on diligence materiality and on the scope of disclosure schedules.

Customization never extends to deleting a part of the profile. When a user asks to "remove" something, the skill instructs Claude to set it to `[Not configured]` and to explain what that means for the plugin's behavior.